**Logs show rate limit errors from the Claude API, yet our per-minute request count is well under the limit. Bug?**

Probably not. Look at how the requests were spaced inside that minute. The Claude API can enforce a rate limit over a shorter interval than the period it is stated in. A limit of 60 requests per minute (RPM), for instance, might be enforced as 1 request per second. In that case, ten calls launched in the same second can exceed the limit and trigger rate limit errors even if nothing else is sent for the rest of the minute. Short bursts are the thing to check, and spreading the requests out over time addresses them.